# Questions a Controller Might Ask About Contract Intake in Claude Cowork

In contract to ledger extraction, Claude Cowork pulls ASC 606 fields from executed contracts into a revenue recognition (rev-rec) intake sheet.

**Who makes the accounting call on an unusual deal?**
The accountant does. The prompt tells Claude to flag any contract that doesn't match a standard pattern for review before booking. Standard deals move through, and the odd ones stop at the accountant's desk.

**Who decides what counts as standard?**
Your own ASC 606 policy memo. Put it in the working folder, for example as `asc606-policy.md`, and "standard pattern" takes the meaning that the memo gives it.

**How do we keep the policy attached to the work?**
Create a project from the rev-rec folder. The project keeps three things attached: the policy, the field list and the standard-deal patterns.

**Can intake run on a schedule?**
Yes. Either ask Claude to set up a scheduled task or open Scheduled in the sidebar. One example runs every weekday at 5pm. It applies the team's customized contract-to-ledger skill to any executed contract added to the intake folder since the previous run, appends the results to the intake sheet, and posts the exception list to `#revenue-ops`.

**Is there something for tracking the month-end close itself?**
The Finance plugin includes `/close-management`, a skill that manages the month-end close process with task sequencing, dependencies and status tracking. It addresses the running of the close, whereas the contract-to-ledger skill addresses getting contract fields into the intake sheet and surfacing exceptions.